Two Kubernetes Secrets, `mcp-tunnel` and `tunnel-ca`, can hold the key of the certificate authority (CA) for a Claude Enterprise MCP tunnel. The setup component fills `mcp-tunnel` with its CA and the server certificate under the "Setup token" option. You fill `tunnel-ca` with `ca.crt` and `ca.key` under the "Your own CA" option. In both cases the key is in the deployment, so anyone who can read the namespace's Secrets can read it.